After pointing a ticket-sorting script at a different Claude model, a help desk developer gets a 400 `invalid_request_error` from the Claude API on every request:

```text
"thinking.type.disabled" is not supported for this model. Use "thinking.type.adaptive" and to minimize thinking, set "output_config.effort" to "low".
```

This message means the chosen model always thinks. Swapping in `"between_tools"` will not get around it, because such a model returns the same message with that name substituted.

He has two ways forward. One is to stay on the model, omit `thinking` and lower the effort level:

```json
{"output_config": {"effort": "low"}}
```

The other is to choose a model that can turn thinking off, such as Claude Haiku 5.5 or Claude Opus 5, which accept `{"type": "disabled"}` at `high` effort or lower.